A customer service lead has an inquiry that went quiet, and then the customer's reply finally arrives. She wonders whether the old inquiry was shut automatically and whether the reply starts a fresh one.

Neither happens under the claude-for-manufacturing plugin's intake form contract. The `inquiry_state` field is `open`, `stale` or `superseded`, and the `customer-inquiry-intake` skill never sets it to `closed` or `declined`. An inquiry that has gone stale waiting on the customer is marked `stale`, and `stale_since`, a timestamp with zone, is then required.

The customer's reply goes into the optional `answers_received` list, where each answer is stored with its date and its `source_ref`, the pointer to where it came from. Answers revise the existing inquiry. They never open a new one, so the lead keeps working on the same form.